**Which tools should load immediately under tool search**

An application that calls the same few tools in most conversations can spare Claude a search step by loading them up front. In the Claude API, the guidance is to do this for the 3–5 tools used most often. The search tool (`tool_search_tool_regex_20251119` or `tool_search_tool_bm25_20251119`, available on Claude 4.5 and later models) is under a firmer rule: it is never deferred. Both cases come down to leaving `defer_loading: true`, the flag that delays loading until discovery, off those entries in the `tools` array.